Product names from a craft brewery's label tool kept coming out too similar, so its developer had tuned the randomness settings in every request. After the model changed to Claude Opus 4.8, each call to the Claude API failed with HTTP 400.

Those settings are the sampling parameters `temperature`, `top_p` and `top_k`. They are removed on Claude Opus 5.6, Claude Sonnet 5.6, Claude Opus 5.5, Claude Opus 5, Fable 5/5.1/5.2, Opus 4.8 and Opus 4.7, and a request carrying any one of them is rejected with a 400. Choosing a different number does not help: the fix is to delete the parameter from the request body.

One exception exists. Claude Sonnet 5.6 can accept a default value on API versions before `2026-10-21`. On version `2026-10-21`, any `temperature`, `top_p` or `top_k` is a 400 for every model.